**Message threads and reports in Anthropic Ruby SDK 2.2.0**

Version 2.2.0 of the Anthropic Ruby SDK, released on 2026-10-23, added support for message threads. It also added usage and cost reports by dimension and marked the older reports as legacy. The usage and cost reports were extended again in version 2.7.0 (2026-11-09), which added filtering and grouping by parent organization.